**Q: I counted the thinking text that came back from the Claude Messages API, and it's far shorter than `thinking_tokens` says. Is the number wrong?**

The number is probably right, because the two measure different things. In a Messages API response, `usage.output_tokens_details.thinking_tokens` counts the output tokens the model generated as internal reasoning, and that count includes the delimiter tokens that mark off thinking blocks. It reflects the raw reasoning. The thinking text in the response body can be a summary of that reasoning, so it may be shorter.

Expect a little imprecision as well: the value can differ by a small number of tokens from the exact count the model generated. The field defaults to 0 and has a minimum of 0. Its parent object, `output_tokens_details`, can be null.